**Q: I'm extracting fields from support emails with Claude's structured outputs. One email failed with `schema_enforcement_failed`, I retried, and it failed again. Should I keep looping or just skip it?**

Neither. After a second `schema_enforcement_failed`, the stop reason that models later than Claude 5.5 can return for output that doesn't match your schema, compare your prompt with your schema. Confirm that both ask for the same keys and the same values.

When the two already agree, log the request or route it to a person rather than dropping it. More Claude API attempts might not help, for either of two reasons: the email may lack a value that your schema requires, or it may be a case that your schema can't express.